**Worked Example: From a Health Question to an Evidence Table with SciSpace**

This walk-through uses the sample prompts that the SciSpace listing in the Claude marketplace suggests. SciSpace is a plugin that lets Claude search scholarly papers, and the listing says that no sign-in is needed.

**Step 1: Search.** The user types the first suggested prompt: "Find recent studies on intermittent fasting and cardiovascular health." SciSpace accepts a topic or a research question and applies question-aware semantic search. Relevant studies come back in an interactive table in Claude, and each one shows its title, authors, year, citation count and abstract, together with a link to the original paper.

**Step 2: Add columns.** The next prompt is "Add columns for methods, population sample and findings." AI-generated columns are added to the search results, which turns them into an evidence table where the studies can be compared side by side. Other columns that the listing names as examples include results, limitations, datasets, research gaps and future research.

**Step 3: Verify.** Every result links back to the original paper so that the user can verify it. A reader who wants to confirm what an AI-generated findings column says about one fasting study can follow that study's link and read the paper itself.

The listing describes SciSpace as read-only: it searches its public index of papers and does not access the user's files or accounts.

A third sample prompt combines a search with a request for summaries: "Search papers on retrieval-augmented generation and summarize the top 5."